If a second Claude Managed Agents session that uses a given GitHub repository starts more quickly than the first one did, caching is a likely reason. The Managed Agents beta caches the GitHub repositories that sessions mount in their sandboxes, and the speedup goes to future sessions pointed at the same repository through a `github_repository` resource.